Mateo displays code-review results in a narrow sidebar. He has been chopping long descriptions at a fixed length and guessing from keywords which issues are minor, with poor results.

Findings from the Claude Code `ReportFindings` tool, typed in the TypeScript Agent SDK, can carry three optional fields that suit this job, each with its own minimum version:

- `short_summary` is a compressed label of at most 60 characters for compact display. It requires Claude Code v2.1.212 or later.
- `category` is a short kebab-case slug (lowercase words joined by hyphens) for the finding type, such as `correctness` or `test-coverage`. It requires v2.1.199 or later.
- `severity` rates the finding as `"important"`, `"pre_existing"` or `"nit"`. It requires v2.1.328 or later.

Since any of them can be missing, Mateo's sidebar can fall back to the required `summary` field when no short label arrives.